**Interrupting and redirecting in one request gets a 400**

A client wants to halt the agent and hand it new instructions in a single send while a call awaits an answer. Claude Managed Agents rejects that pairing of `user.interrupt` and `user.message` with a 400, even with async tools on. A `user.define_outcome` is refused the same way, and these are examples, not a full list. The message on its own goes through, as does a message with a `system.message` after it, unless the session has reached its budget. The state where these rules apply is `requires_action`.